The legacy Usage and Cost API and the Usage and Cost Analytics API label a Claude Platform organization's default workspace differently. In reports from the legacy API, the default workspace's `workspace_id` is `null`. The Usage and Cost Analytics API instead reports that workspace's usage and cost under its actual ID, which begins with `wrkspc_` like the ID of any other workspace.